A developer tuning a grant-application agent on Claude Managed Agents has three throwaway scripts: one prints progress, one posts a follow-up instruction, and one answers approval requests.

One command from the `ant` CLI replaces them. Version 1.32.0, noted on September 10, 2026, added a command that attaches the terminal to a Managed Agents session:

```
ant beta:sessions connect
```

Once connected, the developer can follow the session live, send it messages, and allow or deny tool calls that are waiting for approval.

When a graphical view is easier to read than terminal output, passing `--web` serves the Claude Console's session viewer locally and opens the session there instead. An installation older than 1.32.0 needs upgrading first, since that version introduced the command.